A graduate student has patched a small bug in her fork of the Claude Agent SDK for Python and wants her style and type errors caught before she opens a pull request. The CLAUDE.md project file of the anthropics/claude-agent-sdk-python repository lists the commands for this. Linting and style use ruff, and typechecking uses mypy:

```bash
# Lint and style
# Check for issues and fix automatically
python -m ruff check src/ tests/ scripts/ --fix
python -m ruff format src/ tests/ scripts/

# Typecheck
python -m mypy src/ scripts/
```

The first ruff command checks for issues and, because of `--fix`, fixes them automatically. The second one formats the code. Both ruff commands cover three directories: `src/`, `tests/` and `scripts/`. The mypy command covers only `src/` and `scripts/`, so the test directory is linted and formatted but is not part of the listed typecheck command.